**Our teams use different languages. What's the call to delete an entire memory store in each SDK?**

All of these map to `DELETE /v1/memory_stores/{memory_store_id}` for Claude Managed Agents memory stores, which are in beta:

| Language | Call |
| --- | --- |
| Python, Ruby | `client.beta.memory_stores.delete()` |
| TypeScript | `client.beta.memoryStores.delete()` |
| Go, C# | `client.Beta.MemoryStores.Delete()` |
| Java | `client.beta().memoryStores().delete()` |
| PHP | `$client->beta->memoryStores->delete()` |
| Rust | `client.beta().memory_stores().delete()` |
| CLI | `ant beta:memory-stores delete` |

Deletion is permanent. The store's memories and its versions (the recorded history of changes) are removed along with it. If you only want the store to become read-only and unattachable to new sessions, archive it instead, keeping in mind that archiving is one-way.